After getting an Anthropic organization to register its hotel clients, a concierge-messaging vendor on Microsoft Foundry drafted a change that would send all chat traffic with that organization's credentials. A reviewer asked whether the change was needed.

It isn't. The records in question are user profiles, which attribute Claude requests to end customers. On Microsoft Foundry, Amazon Bedrock and Claude Models on Google Cloud (Google managed), user profiles are created in an Anthropic organization on another platform, usually the Claude API. That organization's credentials have a single job, which is managing the profiles.

The vendor therefore keeps two credential sets. Its onboarding job creates a profile for each hotel with the Anthropic organization's credentials. Its chat service continues calling Claude with Microsoft Foundry credentials, as before. A deployment on Amazon Bedrock or Google-managed Claude Models would split the same way, with that cloud's credentials used for requests to Claude.